# Path anchors in Claude Code permission rules

For Claude's file tools, the paths inside Claude Code `Read` and `Edit` permission rules are written in gitignore pattern syntax. The first characters of a pattern decide its anchor, the directory from which matching begins. There are four types:

| Form | Anchor | Example |
| - | - | - |
| `//path` | Filesystem root | `Read(//Users/alice/secrets/**)` |
| `~/path` | Home directory | `Read(~/Documents/*.pdf)` |
| `/path` | The settings source | `Edit(/src/**/*.ts)` |
| `path` or `./path` | Current directory | `Read(*.env)` |

The third row departs from shell habit. One leading slash does not mean the filesystem root, so `/Users/alice/file` is not absolute in a rule. It is resolved against the settings source, meaning the place where the rule was defined. The absolute spelling doubles the slash: `//Users/alice/file`, or `Edit(//tmp/scratch.txt)` for the file `/tmp/scratch.txt`.

Each settings source has an associated directory:

- Project settings (`.claude/settings.json`), local settings (`.claude/settings.local.json`), CLI flags and session rules resolve `/path` to `<primary working directory>/path`.
- User settings (`~/.claude/settings.json`) resolve it to `~/.claude/path`.
- A file supplied with `--settings <file>` resolves it to `<directory of file>/path`.

When you create a rule with the `/permissions` command, it takes the anchor of whichever settings file you save it in. Identical rule text can therefore refer to different locations in different files.

Consider `Edit(/docs/**)` in project settings. It covers edits under `<primary working directory>/docs/`. Two tempting readings are wrong. It doesn't refer to `/docs/` at the top of the filesystem. It also doesn't refer to `<primary working directory>/.claude/docs/`, even though the project settings file sits inside `.claude`.